**Why a tool-less agent replies only once**

One request, one response, and no intermediate steps: that is what happens when an agent has no tools to call. An agentic loop exists to pass tool calls and their results back and forth, so it never starts in that setup. Streaming, message parsing and the connection lifecycle are handled for the developer all the same. This describes a Claude Agent SDK agent configured with just a model and a system prompt, like the `claude-sonnet-4-6` agent at Stage 0 of the Python agent-sdk-workshop guided demo.